**`mcp-proxy` doesn't authenticate callers**

`mcp-proxy`, the proxy in the Claude Enterprise MCP tunnel stack, routes requests to your MCP servers without authenticating its caller. Any process able to reach the proxy can therefore reach those servers. A Docker Compose deployment keeps other processes away in three ways: the Compose file has no `ports` entries, other containers stay off the Docker network that Compose creates, and only a limited set of people can run processes on the host.